Ingrid, an engineering manager at an online learning company, is reviewing two estimates for a video script feature. One proposes a single all-purpose Claude prompt. The other proposes sorting topics into six genres with separate handling for each, and it takes noticeably longer to build.

The larger estimate describes a routing workflow, where input is categorized and then sent to one specialized pipeline. Its cost is upfront complexity: the team has to build multiple pipelines, each with its own workflow, prompts or tools, plus the categorization step. The payoff is significantly better results than handling everything with a single generic approach, which gives mediocre output when topics differ as much as programming and surfing do. Routing suits teams that want to optimize for quality over simplicity, so Ingrid's choice depends on whether script quality across genres matters more to her than a simpler build.